**Q: We already have chat and calendar connected. What does the Operations plugin's status-report skill actually do with those two?**

Each connector adds its own instructions in the status-report skill from Anthropic's Operations plugin. With a chat connector in place, the skill tells Claude to scan recent team discussions for decisions and blockers worth including in the report. It also tells Claude to offer to post the finished report to a channel, so posting is presented to you as an offer. With a calendar connector, the instruction is to reference key meetings and decisions from the reporting period. The skill writes these connectors as the placeholders `~~chat` and `~~calendar`, and each set of steps applies only if that connector is connected.